**Q: I keep seeing "adaptive thinking" next to the new Claude models. What does it mean, and is it something I switch on?**

Adaptive thinking means the model decides for itself how much to think. You steer that decision with the effort parameter instead of specifying an amount of thinking.

On Claude Fable 5.2, Claude Opus 5.6 and Claude Sonnet 5.6, adaptive thinking is always on, so there is nothing to enable; effort is the control you work with. Claude Haiku 5.5 supports adaptive thinking too, but it is the one model in the latest lineup that isn't marked always on. If your code targets several of these models, don't carry the always-on assumption over to Haiku 5.5.